# Feature ticket: "always keep the user's opening brief visible"

**Request.** A writing assistant on the Claude API shortens long sessions with on-demand compaction (beta `compact-2026-09-04`), which returns a signed `compaction` block summarizing the messages sent to it. Product asks that the user's first message be pinned verbatim right after the summary. A prototype did this and every call returned 200.

**Decision: won't do as prototyped.**

The successful calls prove little. Summarized messages that are re-sent after the block can pass with no error. The model then sees the brief in the summary and again word for word. On a model with preserved thinking, where replayed `thinking` blocks are verified against the preceding conversation, the thinking in re-sent messages and after them turns invalid. The API does not clean this up, so our client has to drop the message.

The rule leaves no room for pinning. What comes off the front of the history is exactly the set of messages the compaction request carried, and none of it may be held back. The cut must not go further either: turns appended after the compaction request went out are kept whole, thinking included, and that thinking keeps verifying.

**Regression coverage.** Our captures for the `prefix_diff.py` script, which compares logged requests, omitted the compaction request. Adding it lets the script confirm that the dropped range equals the messages that request carried. It also enables two checks on `system` and `tools`: the compaction request's against the conversation's, and those of the adopting request (the first to carry the block) against the compaction request's.